**Q: My sample mixes neurons with other cells, and one mitochondrial cutoff seems unfair to the neurons. How does single-cell-rna-qc handle that?**

An example in the single-cell-rna-qc skill of Anthropic's Bio-Research plugin applies separate cutoffs with `apply_hard_threshold` from `qc_core.py`. It assumes `cell_type` metadata exists in `adata.obs` and that `calculate_qc_metrics(adata, inplace=True)` has already run. Because neurons tolerate a higher mitochondrial percentage, they get a `pct_counts_mt` cutoff of 15, while other cells get a stricter cutoff of 8:

```python
neurons = adata.obs['cell_type'] == 'neuron'
other_cells = ~neurons

neuron_qc = apply_hard_threshold(adata[neurons], 'pct_counts_mt', 15, operator='>')
other_qc = apply_hard_threshold(adata[other_cells], 'pct_counts_mt', 8, operator='>')
```

Each call returns a boolean mask for its subset.